**I learn best by reading real examples. Which existing Claude Code plugin skills are worth studying before I write mine?**

The skill-development skill in Anthropic's plugin-dev toolkit recommends using the toolkit's other skills as templates, and it says what each one demonstrates:

- **hook-development**: progressive disclosure (a lean SKILL.md with details kept in separate files) and utilities.
- **agent-development**: AI-assisted creation and references.
- **mcp-integration**: comprehensive references.
- **plugin-settings**: real-world examples.
- **command-development**: clear critical concepts.
- **plugin-structure**: good organization.

These six skills sit in directories alongside skill-development, at relative paths such as `../hook-development/` and `../plugin-structure/`.